A developer who wants a commit message written in the style of the repository's existing history can have Claude Code draft it. Claude checks git status, reads the changes whether or not they have been staged, and studies recent commit messages to pick up the repository's style. It then writes the message, stages the files that are relevant and makes the commit. The slash command that starts this sequence is `/commit`, from Anthropic's Commit Commands Plugin.